A platform administrator packages a support-ticket agent into a container image. No custom path to Claude Code is configured, yet inside the container the agent can't start it.

Here the failing file is the Claude Code binary bundled with the Claude Agent SDK. In a container image, the usual cause is a binary that doesn't match the container's architecture or libc (the system C library), or one that lost its execute permission in the image build. The Python SDK shows `Failed to start Claude Code: <detail>`, and TypeScript can show `Claude Code native binary at <path> exists but failed to launch`.

Two fixes apply in either SDK. He can reinstall the SDK during the image build so that the bundled binary matches the container's platform, or rebuild the image for the architecture it runs on.